**The queue of a `self_hosted` environment**

A `self_hosted` environment in Claude Managed Agents (beta) works as a queue of sessions. Each session created against it is enqueued as a work item and waits there until an environment worker, a process you run on your own infrastructure, claims it. Having no worker connected does not cause an error: the session remains in the queue and does not fail.